Before any live tools run against a GoHighLevel CRM, the MakeBox for GoHighLevel plugin for Claude has a step that establishes which location is selected, what the subscription is and which CRM task is relevant. Setting up and using the MakeBox GoHighLevel MCP connection belongs to the same component. Both duties are assigned to the plugin's skill named makebox-ghl.